Dmitri, a backend engineer who mostly writes Go, has been asked to prototype a TypeScript client for his company's Model Context Protocol (MCP) server. He has been copying compiler settings from unrelated projects and does not know which combination suits this one.

The TypeScript version of the "Build an MCP client" tutorial, written for Node.js 24 or higher and the TypeScript MCP SDK 2.0.0 or higher, supplies a complete `tsconfig.json` for the project root:

```json
{
  "compilerOptions": {
    "target": "ES2022",
    "module": "Node16",
    "moduleResolution": "Node16",
    "types": ["node"],
    "outDir": "./build",
    "rootDir": "./",
    "strict": true,
    "esModuleInterop": true,
    "skipLibCheck": true,
    "forceConsistentCasingInFileNames": true
  },
  "include": ["index.ts"],
  "exclude": ["node_modules"]
}
```

With it, Dmitri compiles for `ES2022`, uses `Node16` for both modules and module resolution, and gets his output in `./build`. Only `index.ts` is included, `node_modules` is left out, and all four boolean options are turned on.